Session data stored in Redis can disappear without warning if Redis evicts it, and it can grow without limit because the lists have no bound. Both risks apply to the Redis reference `SessionStore` adapter in the Claude Agent SDK for Python when it is taken to production. For growth, subclass the adapter and add a TTL through `EXPIRE` where one is needed. For silent loss, either use a dedicated DB or set `maxmemory-policy noeviction`.